# Decision guide: should your Claude organization turn on Skills before November 30, 2026?

This guide is for admins of Claude Team and Enterprise plans. Starting November 30, 2026, an organization with the Skills setting disabled also has plugins blocked in the Claude Desktop app. The reason is that skills become packaged into plugins. Claude on the web and Claude Code already behave this way, so the change brings Desktop into line with them.

**Skills are already enabled.** No action is needed.

**Skills are disabled and members should keep plugins in Claude Desktop.** Turn Skills on before November 30, 2026.

**Skills are disabled and you want plugins blocked.** Leave the setting off. Plugins stop working in Claude Cowork and the Code tab starting November 30, 2026.

## Turning the setting on

Only an owner can do this.

1. Go to Organization settings > Library > Policy.
2. If Cloud code execution and file creation is off, turn it on. Plugins require it.
3. Turn on Skills. This setting is renamed Plugins on November 30, 2026, so look for that name from that date onward.

## If your organization uses the HIPAA configuration

Enabling the setting has no effect on what your BAA (business associate agreement) covers. Connectors, plugins, and skills fall outside the BAA, both before and after an owner turns them on. Keep protected health information (PHI) out of all three.